May 30, 2024 and June 20, 2024 were the general availability dates of two distinct Anthropic releases, and treating them as one launch on June 20 is a factual error. The later date, June 20, belonged to the model Claude 3.5 Sonnet. The earlier date, May 30, marked the day that tool use became generally available.